Sofia runs an online shop's engineering alone and keeps several Claude Code jobs going at once. She has been tracking them on a sticky note, and she wants one place to watch the work and send off new jobs.

Agent view is the Claude Code feature for this. It lets her monitor and dispatch parallel background sessions, and it opens with:

```bash
claude agents
```

When she cares only about the storefront project, `--cwd <path>` limits the view to sessions started under that directory:

```bash
claude agents --cwd ~/projects/storefront
```

Opening agent view requires an interactive terminal, so Sofia runs these commands at her own prompt. For scripting, `claude agents --json` prints active sessions as a JSON array.